If Claude Code turns down every prompt even though `claude auth login` signed the developer in to the Enterprise Admin Console organization, the gateway or Amazon Bedrock proxy may have a sign-in of its own that is still pending. A second sign-in is also part of setup where Claude Code handles in-app Google, Workforce Identity, or Entra ID sign-in. The developer starts it by running `/login` inside Claude Code and following the steps. For a sign-in through the identity provider, Google, or Microsoft Entra ID, the VS Code route is `claude auth login --organization-gateway` in a terminal.